After listing every place he uses AI, a songwriter called Emeka noticed that he would happily mention some entries to his bandmates and would rather keep others to himself. He does not know what to do with that discomfort.

The reflection at the end of the Claude Academy lesson "AI roles as Delegation outcomes," Lesson 7 of "AI Fluency for Creative Work," asks about this. Its first prompt concerns the learner's touchpoint map, the record of where AI shows up in their practice: did anything in it come as a surprise, and had they been avoiding looking on purpose? The second prompt concerns the five roles, No AI, Consultant, Tool Builder, Co-Creator and Medium. It asks which role felt most comfortable to claim, which one the learner would hesitate to say out loud to a client or peer, and what is behind that hesitation. Emeka can answer with his bandmates in mind.